**Troubleshooting: plugin marketplace allow and block lists in Claude**

An Owner or Primary Owner of a Claude Team or Enterprise organization can limit which plugin marketplaces people add. The controls are `strictKnownMarketplaces` (an allow list) and `blockedMarketplaces` (a block list), placed alone or together in the Claude Code managed settings JSON. They also apply in Claude and Claude Cowork.

**A repository we allowed is refused.** Compare the capitalization first. Allow list matching is case-sensitive, so the GitHub organization name has to match what GitHub displays. Then look at the block list, since a source named on both lists is blocked.

**An owner was refused while adding a marketplace for the whole organization.** That is expected. The check runs whenever someone adds a marketplace from a Git repository in Claude, Claude Desktop or Cowork, and it covers both personal additions in Customize and organization-wide ones in Organization settings > Plugins & skills.

**The lists work in Claude Code but not in Claude or Cowork.** They were probably deployed to computers as a `managed-settings.json` file or an MDM policy, which applies only to Claude Code on those computers. Set them in Organization settings, under Managed settings.

**An Anthropic-built marketplace isn't refused.** Anthropic-built marketplaces are the exception to the check.

**A disallowed marketplace is still present.** Marketplaces added before the lists were set aren't re-checked. They remain until someone removes them.

**Users still upload plugin files.** Uploaded plugins aren't checked against either list. To stop uploads, open the "Policy" tab in Organization settings > Plugins & skills and turn off User-created skills.